The lead of a small tools team wants to move her command-line program off Python, but she worries that a quick AI-driven rewrite would quietly change what the commands print. What checks would a fast port need?

One answer comes from Mike Krieger, co-lead of Anthropic Labs, whose project Anthropic described in its July 16, 2026 code migration article. He migrated a Python codebase to 165,000 lines of TypeScript over a weekend. The speed came with layers of checking. The run involved hundreds of agents, eight phase gates, and three adversarial review rounds. It ended with a parity check, a comparison of old and new behavior, that diffed every command's output against the Python original. That last step addresses her worry, since a change in a command's output shows up as a difference against the original.